**Regulatory Legal: what the plugin does and how it is built**

Regulatory Legal is a plugin in the Claude marketplace on claude.com. According to its listing, it does four jobs. It watches regulatory feeds, it diffs new rules against the team's policy library, it tracks comment deadlines and open gaps, and it writes the digest that the team reads on Monday morning. To diff, here, means to compare a new rule with the policies that the team already has.

The plugin has seven components. Six are skills: cold-start-interview, comments, customize, gap-surfacer, gaps and matter-workspace. The seventh, reg-change-monitor, is a scheduled agent.

The agent handles the recurring work. It checks regulatory feeds and posts a filtered digest. The filter is the materiality threshold, a setting that the plugin learns from the user so that the monitor surfaces signal instead of noise. How often the agent runs depends on the cadence recorded in this file:

```
~/.claude/plugins/config/claude-for-legal/regulatory-legal/CLAUDE.md
```

One of the six skills differs in kind from the rest. The listing labels gap-surfacer a reference: it is the shared framework for tracking gaps and comments, and it backs two commands.

```
/regulatory-legal:gaps
/regulatory-legal:comments
```

Within that framework, gap-surfacer tracks open policy gaps together with their remediation status, and it ingests gaps from policy-diff. The tracking of deadlines and gaps that the plugin advertises therefore rests on one common framework, used by both commands.